Two teammates at a game studio ask the same question on the same morning. Tomasz runs Fedora and wants Claude to help with his code. Dana uses Windows but keeps her projects in a Linux distribution under WSL 2, and she assumes she should install the Linux app inside it.

Neither of them should install the Claude desktop app for Linux, which is in beta and requires a Debian-based distribution (Ubuntu 22.04 or later, or Debian 12 or later).

Fedora isn't Debian-based, and neither is Arch. On such distributions, the tool to run is the Claude Code CLI, the command-line version, so that is what Tomasz uses.

Dana has a different route. On Windows with WSL 2, she installs the Windows desktop app and runs her Claude Code sessions inside her WSL distribution.